A screenshot pasted into Cowork on a user's machine doesn't reach the transcript that a Claude Enterprise organization retrieves through the Claude Compliance API. Neither do PDFs, other binary or structured blocks, or non-text items in tool results. Each omission leaves bracketed text and `truncated: true`. Inside a tool result, all such items collapse into one `[N non-text item(s) not shown]` entry. A whole block becomes a `text` block reading `[<block type> content not shown]`, so the screenshot reads `[image content not shown]`.